Use of the Claude Science plugin inside chat or Cowork may appear in the legacy Claude Enterprise cost report under the product values `chat`, `cowork` or `chat_cowork_unified`. A reader looking for that plugin's cost in `GET /v1/organizations/analytics/cost_report` (Claude Enterprise plan, `read:analytics` scope) therefore cannot count on finding it in the rows for Claude Science itself, whose `product` value is `science`.